Organization membership in Claude for Government is exclusive: a user never belongs to more than one organization at a time. An organization is a workspace in the agency's tenant that holds a set of users and seats along with its own spend caps and product settings. A tenant can have several of these workspaces, but no user is a member of two of them at once.